Seeing `cache_control` breakpoints in Claude API request code answers only whether prompt caching has been configured. A cost review also wants observed behavior from real traffic, so it goes on to examine the cache token counts that requests have produced. The figures to read for that purpose are `cache_read_input_tokens` and `cache_creation_input_tokens`, considered together with whichever breakpoints the code contains.